RAINN's Signal Messenger integration lets survivors of sexual violence contact the Rape, Abuse & Incest National Network over the encrypted messaging app. CTO William Bondurant said the team shipped the full integration in roughly 30 days using Claude Code. He also said RAINN is one of the first crisis hotlines that people can reach out to directly over Signal.